`go install github.com/anthropics/anthropic-cli/v2/cmd/ant@latest` installs `ant`, the Claude API sign-in CLI, from source. It requires Go 1.26.11 or later. The resulting binary is placed in `$(go env GOPATH)/bin`, and you add that directory to `PATH` only if it isn't there already.

```bash
go install github.com/anthropics/anthropic-cli/v2/cmd/ant@latest
export PATH="$PATH:$(go env GOPATH)/bin"
```